# References between files: paths in place of IDs

A Claude API resource often needs another resource's ID, and that ID doesn't exist until the other resource has been created. The `ant` CLI command `ant apply` (1.30.0 or later) solves this by letting a file name its neighbor. At any position where the API expects an ID, the author writes a relative path to the file that declares the resource. The command works out the dependency order, creates the resources in that order, and puts the real IDs into the requests.

A deployment shows three uses of the idea. It is a Markdown file in `deployments/`, with the request body as frontmatter and, as prose, the message that starts each session. Its frontmatter might include:

```yaml
agent: ../agents/reviewer.md
environment_id: ../environments/cloud.yaml
resources:
  - path: ../memory_stores/review-notes.yaml
    access: read_write
```

The `agent` path is sent as an object, `{type: agent, id, version}`. The `environment_id` path is sent as the environment's ID. The memory store path sits inside an object, next to the `access` key.

Agents point outward in the same way. The reviewer can list `../skills/pr-summary` under `skills`, and a lead agent in the same `agents/` directory can take the reviewer as a subagent:

```yaml
multiagent:
  type: multiagent_20261001
  subagents:
    type: enabled
    predefined_agents:
      - ./reviewer.md
```

This last form has a stricter requirement. Paths under `multiagent.subagents.predefined_agents`, and likewise under `multiagent.workflows.predefined_agents`, work only with CLI version 1.40.0 or later.

In such a project the skill has to exist before the reviewer that uses it, and the reviewer before the lead and the deployment that refer to it.